**My plan was an Admin API key at the Enterprise parent level so the Compliance API sees everything. Claude Console won't offer the parent as a choice. Now what?**

Change the plan, because the parent won't show up there. A Claude Enterprise parent organization centralizes identity across its linked organizations and carries no workloads. Claude Console only ever lists the Claude Console organizations linked beneath it, so what you're seeing is expected.

Compliance API callers create one of two keys instead. For full access, the primary owner or an organization owner makes a Compliance Access Key in claude.ai. For Activity Feed access, an organization admin makes a Console Admin API key in Claude Console, which carries `read:compliance_activities` only if created while the Compliance API is enabled.